**Found this in a colleague's notes: an `ant messages count-tokens` line with an `@` in the content and `--transform input_tokens -r` at the end. What are those two bits doing?**

The `@` prefix references a file by path inside the message content, so the `ant` CLI counts that file. The `--transform input_tokens -r` part selects the `input_tokens` value, which is the field where the Claude API reports the token count. Put together:

```sh
ant messages count-tokens --model claude-opus-5-6 \
  --message '{role: user, content: "@./CLAUDE.md"}' \
  --transform input_tokens -r
```

That command gives the Claude token count of `./CLAUDE.md` for `claude-opus-5-6`. To count something else, change the path after the `@`, and keep `--model` matched to the model you'll use for inference.